**I've shipped on the Claude API for a while, and I'm now scoping Enterprise Frontier Safeguards for our customers. What decides which rules we're held to?**

The offering's classification decides. Promptable offerings (open-ended instructions and output) and non-promptable offerings (enforced limits on either or both) each have their own requirements, which hold the rules for Enterprise Frontier Safeguards (EFS). Classification also sets which of your customers, called end customers, you can serve and how many user profiles you need.

For a promptable offering, each end customer must be eligible when you first serve them with EFS. A non-promptable offering with EFS on Claude Platform can serve all its end customers, and only those who store their own safety data and review their own Safety Cases must be eligible. On a cloud platform, including Claude Platform on AWS, start from the requirements for each kind of offering.